User profiles on Claude Models on Google Cloud (Anthropic managed) support four operations: create, retrieve, list and update. Anthropic's docs don't list delete for this platform. There are two ways to make the calls work. One is to use the latest SDK client, and the other is to call the organization-level base URL. Older SDK clients fail at these calls.